**Last I checked, I believed Anthropic's SDKs had nothing for Managed Agents endpoints such as `/v1/agents`. Am I out of date?**

That belief no longer holds. The Anthropic SDKs include support for Claude Managed Agents, covering `/v1/agents`, `/v1/sessions`, `/v1/environments` and related resources. The support is beta, which is why you may have missed it: it lives under beta namespaces and names.

To find it, search your language's SDK repository under `github.com/anthropics/` for `BetaManagedAgents`, `beta.agents` or `beta.sessions`, or for the equivalent namespace in that language. The spelling varies: Python has `client.beta.agents`, Go has `client.Beta.Agents`, and Java has `client.beta().agents()`. Anthropic publishes SDKs for Python, TypeScript, Java, Go, Ruby, C#, PHP and Rust.